`COMPOSE_FILE` has to list every Compose file when a self-hosted Claude Managed Agents stack uses extra ones and its database is being restored from a backup. The list includes `docker-compose.yml` and any `docker-compose.override.yml`, as well as the extras. For example:

```bash
export COMPOSE_FILE=docker-compose.yml:docker-compose.egress.yml
```

A stack with a custom project name needs a second export, `COMPOSE_PROJECT_NAME`. Set these in the terminal that will run all of the restore's `docker compose` commands.